**I added our plugin repo to `strictKnownMarketplaces` in Claude Code's managed settings, expecting our plugin to appear on every laptop. Nothing got installed. What did I miss?**

```json
{
  "strictKnownMarketplaces": [
    { "source": "github", "repo": "example-corp/approved-plugins" }
  ]
}
```

That key is only a marketplace allowlist. It controls which plugins can be installed, and it registers nothing.

Rolling a plugin out takes two more keys in the same managed file. `extraKnownMarketplaces` registers the marketplace on each machine, and `enabledPlugins` names the plugins to install and enable from it.

You also need both keys if the plugin ships hooks and you set `allowManagedHooksOnly`. That setting limits Claude Code to hooks defined in managed settings, Agent SDK hooks, and hooks from plugins the managed settings force-enable, so the two extra keys keep the plugin's hooks running.